**The `req` frame in srt-proxy**

`req` is the message that `srt-proxy`, Anthropic Sandbox Runtime's standalone proxy, sends its decider process for each request before waiting for a `verdict` with `action` set to `allow`, `deny` or `need_body`. Ids start at 1 and strictly increase. `host` and `port` are the CONNECT target, or the absolute URI's on the plain path, in canonical form: lower-case, no trailing dot. `hostHeader` appears when the client sent it. `headers` maps each lower-case name to its values in order, with `Host` apart.

```json
{
  "t": "req",
  "id": 7,
  "method": "POST",
  "host": "api.example.com",
  "port": 443,
  "hostHeader": "api.example.com",
  "sni": "api.example.com",
  "path": "/v1/things",
  "query": "limit=10",
  "headers": { "content-type": ["application/json"], "accept": ["*/*"] }
}
```